`tls.cert_file` is polled by the proxy in a Docker Compose MCP tunnel deployment on Claude Platform (research preview), and the proxy reloads the certificate automatically. Renewing the server certificate therefore needs no restart, in the programmatic flow or the manual one. Token rotation differs: after updating `TUNNEL_TOKEN` you restart cloudflared with `docker compose up -d cloudflared`. The field sits in the proxy config:

```yaml
tls:
  cert_file: /data/tls.crt
  key_file: /data/tls.key
```